**First time doing SaaS diligence here. My target takes over two years to earn back what it spends winning a customer. That's a worry under Anthropic's unit-economics skill, right?**

Right. The metric you describe is CAC payback, the months needed to recover customer acquisition cost. The unit-economics skill, in the private-equity plugin of the anthropics/financial-services repository, rates it concerning over 24 months, good under 18 months and best-in-class under 12 months. The related benchmark is LTV:CAC, the ratio of a customer's lifetime value to the cost of acquiring that customer. The skill rates that ratio best-in-class above 5x, good above 3x and concerning below 2x.